"We never turned reasoning on, so that part of the upgrade doesn't touch us," reasoned the developer of a carpool-matching app. His code displays whatever content block comes first in Claude's reply, and on Claude Haiku 5.5 riders sometimes see nothing.

Leaving out the `thinking` field doesn't mean thinking is off. A Messages API request to Claude Haiku 5.5 without that field runs with adaptive thinking, in which the model may reason before answering. It stays on unless the request sends:

```json
{ "thinking": { "type": "disabled" } }
```

With adaptive thinking, a Claude Haiku 5.5 response can begin with thinking blocks, and their text is empty by default. The first block is therefore not reliably the answer. The fix is to select content blocks by their `type` field instead of by position, even in code that has never set `thinking`.